The `Auth token`, `API key`, and `Login method` lines on the **Status** tab of Claude Code's `/status` menu show which credential a session uses. For an LLM gateway, the organization's proxy to the model provider, an `Auth token` or `API key` line that names `ANTHROPIC_AUTH_TOKEN`, `ANTHROPIC_API_KEY`, or an `apiKeyHelper` confirms that a gateway credential is active. When `Login method` names a claude.ai account and no other line shows your gateway credential, set the credential yourself.